**How is the URL for a server behind an MCP tunnel put together? Will the proxy rewrite my path?**

The proxy leaves the path alone. For MCP tunnels on Claude Platform (research preview), the host is `<subdomain>.<your-tunnel-domain>`, and Anthropic's proxy, which runs in your network, uses that hostname to pick the upstream Model Context Protocol (MCP) server. The path is forwarded untouched, so your server determines it and the tunnel does not. A FastMCP server using the `streamable-http` transport serves at `/mcp`, which gives a URL like `https://echo.YOUR_TUNNEL_DOMAIN_HERE/mcp`. Other servers might use `/` or a custom path, so check that server's documentation before you build the URL.